# Before, during and after: a timeline of one outcome-oriented session

This walkthrough follows a Claude Managed Agents session (beta, header `managed-agents-2026-04-01`) that turns a set of sales exports into a cleaned CSV. It uses an outcome, which is a described end result that a grader checks against a rubric.

**Before the work starts.** The agent needs the exports as input. The developer uploads the files and mounts them in the sandbox, where the agent can read and process them.

**At kickoff.** The developer sends an event to define the target:

```json
{
  "type": "user.define_outcome",
  "description": "Merge the sales exports into one cleaned CSV",
  "rubric": { "type": "file", "file_id": "file_01..." },
  "max_iterations": 5
}
```

**While it runs.** The session event stream is the live channel. Through it the developer sends events, streams responses, and interrupts or redirects the session. Partway through, the `agent.*` events show the agent dropping rows with blank prices. A `user.message` event tells it to keep those rows. Such messages are optional, since the agent iterates without them. Had the developer wanted to stop instead, a `user.interrupt` event would have paused the outcome and set the `result` of `span.outcome_evaluation_end` to `interrupted`.

**At the finish.** The grader returns `satisfied` and the session moves to `idle`. The merged CSV sits in `/mnt/session/outputs/` inside the sandbox.

**Afterward.** Going idle does not erase the record. Managed Agents sessions are stateful resources, and this session's transcript persists until the developer deletes it.